Updating a ticket, posting a message to a channel, drafting a reply and saving a file are all actions that Claude Cowork can take inside a person's existing work systems. Claude can also read the data in those systems to understand what a task involves. The feature behind this read and write access is the connector, which plugs Claude into tools such as Jira, Slack, Microsoft 365, Salesforce or a company's own internal tools. These abilities become available when the connector is enabled.